A contractor's document-translation agent hands off long jobs and keeps chatting while they run. It worked under the contractor's own account, yet under the client's Claude Platform organization each Messages API request returns a 400 `invalid_request_error` that includes `not available for HIPAA-configured organizations`.

The agent relies on async tools, meaning its requests carry the wait tool, a running result, or a late result. The client's organization has HIPAA readiness enabled, and async tools aren't available to such an organization.

The fix is to make every call ordinary, with one final result each. The contractor ends each running call, puts the output Claude should keep into one final result in place of the first result, removes late results and emptied `user` messages, and adds a `user` message if the conversation now ends with Claude's response. The wait tool comes out of `tools`, along with any `tool_addition` or `tool_removal` block that refers to it.